Forwarding an email that carries a file, or sending a draft with a file attached, has to be done in Outlook rather than through Claude. Nor can Claude add a file to a draft that it writes for you. For example, Claude can draft a reply about a vendor contract, but it won't be able to attach the contract. These attachment restrictions are part of how write actions work in Claude's Microsoft 365 connector.